**Does `claude_code.interaction` cover my whole Agent SDK session?**

No, it covers one turn. In Claude Agent SDK traces, which are in beta and need `CLAUDE_CODE_ENHANCED_TELEMETRY_BETA=1`, the `claude_code.interaction` span wraps a single turn of the agent loop: it begins when a prompt is received and ends when a response is produced. It is the parent for the work done in that turn, so the `claude_code.llm_request`, `claude_code.tool` and `claude_code.hook` spans are its children. Hook spans appear only when detailed beta tracing is also enabled. To view several `query()` calls from one session together, filter on the `session.id` attribute instead. Span names may change between releases.